`Cross-matter context:` is a flag in the practice-level CLAUDE.md of the regulatory-legal plugin, part of the anthropics/claude-for-legal repository. Its default is `off`. The plugin's matter-workspace skill states that while the flag is off, a skill working in matter A "never reads" files in `matters/B/` for any other `B`. In the skill's words, "This is the confidentiality guarantee the setting exists to provide."